After a month of running an agent in a single local Docker container, a freelance developer is asked by a client to move it onto their cluster. He worries he will have to rewrite the container build for the new environment.

He does not. In the Claude Agent SDK hosting cookbook (anthropics/claude-cookbooks), the Kubernetes tier uses the same agent image that Tier 1, the local Docker tier, builds from `hosting/Dockerfile`. Across all three tiers (local Docker, Modal and Kubernetes) the agent, the image and the HTTP interface stay the same. What changes is the machinery around the container. Where Tier 1 runs a single container and the Modal tier uses a sandbox, the Kubernetes tier puts a gateway in front that gives each session its own pod, and the cluster enforces what that pod can reach.